# Questions and answers: what goes into and comes out of a crm-autopilot cleanup

These answers describe the worked deal cleanup example of the crm-autopilot skill in Anthropic's Small Business plugin. The deal in it, "Acme Q2 Expansion," is fictional.

**Which checks does the skill run?**
It runs all the field checks in its `cleanup-checklist.md` file against the one deal. Numbered 1 to 7 in the review, they cover last activity date, next-step field, deal stage, close date, amount, associated contacts, and notes hygiene.

**What does notes hygiene mean here?**
It is a search for conflicting notes from the last 90 days. The search in the example finds none, so the item is marked "No action."

**Is HubSpot changed while the checklist is being walked?**
No. The skill holds off on all writes and produces a numbered review list first. Each entry is labeled "Propose," "Flag only — no change" or "No action," and the user is then asked which entries to approve.

**How are approved activities recorded?**
An Apr 18 email from the customer goes into HubSpot as an email activity. An Apr 20 calendar meeting about a legal review goes in as a call activity, together with its attendees.

**What does the closing report contain?**
It opens with "Wrote changes to Acme Q2 Expansion:" and itemizes each write, namely the two logged activities, the updated next step and a newly created contact. It then accounts for what did not change: the close date, left alone at the user's request, and the deal stage, which was only flagged as consistent with reality. The last line is a HubSpot reference to the deal, shown as `[HubSpot: Acme Q2 Expansion]`.